**`BetaRefusalFallbackInterceptor` versus `betaRefusalFallbackMiddleware()` on history**

`BetaRefusalFallbackInterceptor` (Java) and `betaRefusalFallbackMiddleware()` (TypeScript) are two versions of Claude's beta client-side refusal fallback middleware, and they clean history differently. In a turn containing a `fallback` block, which marks a model handover, Java removes these from before the last such block:

- thinking blocks
- `connector_text`
- every `tool_use`
- each `server_tool_use` that has no result

C# and Go do the same. TypeScript removes none of them, nor do Python and Ruby. In those three, leave the blocks out yourself after a fallback that happened partway through a stream.